When a Claude Code or Cowork feature is off in a Claude Enterprise organization with the HIPAA configuration applied, the next step depends on its status. If an Owner can enable it in Organization settings, it is rated "Off until an Owner turns it on." If no setting can enable it, the rating is "Not available." Features that members can use without an Owner doing anything are rated "Available," with one condition: those that live inside Cowork or Claude Desktop's Code tab wait until an Owner has turned on Cowork or the Code tab itself.